A session that starts without one of its repositories, in a Claude Code self-hosted environment (Team and Enterprise public beta), may have had a read-only repository skipped after a refused access check. This happens on runners without a `checkout` hook. For a runner using its own git credentials, the refusals that can be skipped are a not-found answer, missing credentials for the host, and failed authentication. For one using `--use-anthropic-git-proxy`, it is `access denied by the git proxy`, noted as `blocked by the git proxy`. The log line naming the refusal is `[runner:warn] could not access context source`.